An administrator at a publishing house knows that the owner chose "Keep disabled" for the merged chat and Cowork setup. While browsing the Claude analytics dashboard, he spots a page called Chat and Cowork unified under Apps and fears someone switched the feature on without telling him.

The page's presence doesn't show that. It appears for every organization that can turn on the new unified Claude experience, whether or not the experience is on yet. A Team organization that is able to enable it therefore sees the page, which shows daily active users, even while members are still on separate chat and Cowork. The actual state is held in the Chat and Cowork unified setting in Organization settings > Capabilities, where an Owner or Primary Owner turns it on.